Owen Morgan, co-founder and CTO of the education company Dolly, said the company found a record-keeping problem in schools. "We discovered that teachers lack the time and proper tools to maintain quality records of student performance," he said in Anthropic's Dolly case study. He added that most teachers rely on basic applications that pull generic comments from pre-written libraries, which provide no real context or personalization.